**I'm hitting the organization users endpoint with plain curl, no SDK. Will one call return the full member list?**

Each request returns one page. A raw HTTP call to a list endpoint of the Admin API, the Claude Platform API for managing your Anthropic organization, does no automatic paging:

```bash
curl "https://api.anthropic.com/v1/organizations/users?limit=10" \
  -H "x-api-key: $ANTHROPIC_API_KEY"
```

The example shows the path and the credential header, with an Admin API key (`sk-ant-admin...`) in the variable. To read past the first page of `GET /v1/organizations/users?limit=10`, use cursor pagination: send further requests that continue from where the previous page ended, with the cursor details given in the Admin API reference. If you would prefer not to write that loop, the SDKs offer auto-paging, such as iterating over `client.beta.organization.users.list(limit=10)` in Python.